**Q: How should a support prompt be formatted on a student worksheet in `k12-lesson-differentiation`?**

Anthropic's skill gives each scaffold prompt, a prompt that supports a student through a task, a short student-friendly subheading on its own line. Examples are "Observe the data first" and "Check your thinking". The prompt follows below it as a normal paragraph. A long bold inline label is never used; the skill's example of what to avoid is "**Before Task 2 — sensemaking check:** Complete this sentence…". The subheading should name what the student does, not the pedagogy behind the prompt.